A project-management product already has a basic Claude login, a redirect to `https://auth.claude.com/oauth/authorize`. Three tickets have since arrived, and each matches a variation on the first step of Sign in with Claude (beta), the step that sends the user off to authorize.

The first ticket asks to keep the authorization URL's values out of the browser. The answer is a pushed authorization request, which adds one request from the back end.

The second comes from an engineer whose feature needs a new ID token some time after login. For that, the app asks for a refresh token.

The third concerns an account settings page, where customers already logged in to the product can add Claude as another way to log in. In this case the flow starts from a form, so the plain link in the mockup gets replaced.